# Why Code Mode stays off after a user enables it

A Claude Desktop on third-party (3P) user may find that Code Mode, the experimental Claude Code scripting feature, remains off on a device configured by a bootstrap server or a managed source like an MDM profile. Any one of four limits causes this: a tool or rule set to `"ask"` in `builtinToolPolicy`, a tool removed from Code sessions by `disabledBuiltinTools`, a set `allowedWorkspaceFolders`, or no `*` in `allowedEgressHosts`. The last doesn't apply if the administrator allows Code Mode where the sandbox is required. Sessions already running in Code Mode on SSH hosts can keep it until archived or deleted by the user.